**I set `upload_roots=["/task/files/in"]` and `download_dir="/task/files"` and got a configuration error. Why?**

Your download directory contains the upload root. The file policy of the browser toolset (Anthropic Python and TypeScript SDKs, beta) raises a configuration error in three cases: the download directory is an upload root, it is inside one, or it contains one. Use separate directories:

```python
BetaLocalFilePolicy(
    upload_roots=["/task/uploads"],
    download_dir="/task/downloads",
    expose_download_paths=False,
)
```

Passing this check doesn't prove that the directories are separate, because it can miss a symlink. Make sure yourself that no symlink turns the download directory into an upload root or places one inside the other. TypeScript's `BetaNodeFilePolicy` follows the same rule with `uploadRoots` and `downloadDir`.